**Do I have to count tokens myself to work out what each Claude ticket classification costs?**

You don't. The Claude API response reports how many input and output tokens the call used. With the Anthropic Python SDK, those statistics are on the `usage` attribute of the returned message:

```python
message = client.messages.create(
    model="claude-haiku-5-5",
    max_tokens=2048,
    output_config={"effort": "low"},
    messages=[{"role": "user", "content": classification_prompt}],
)
usage = message.usage
```

Here `client` is `anthropic.Anthropic()` and `classification_prompt` is the prompt containing the ticket. Anthropic's ticket routing evaluation returns `usage` from the classification function along with the summary, the intent and a correctness flag. You then calculate cost per classification from the input and output tokens.